**I'm reading the openshell-policy quickstart for Claude Managed Agents and I see both `on-work.sh` and `hook.sh`. Which one does what?**

They split mechanics from decisions, and both run on the sandbox host for each session. The script `../openshell/on-work.sh` owns the sandbox lifecycle and the token handoff. The hook, `dispatcher/hook.sh`, decides. It takes the session's profile, meaning the settings for that kind of agent, from the operator's environment map. It takes the agent's id and version from the session itself, read with the session's own token. It refuses a session covered by a stop from the kill switch, and it refuses an agent that the profile does not admit. Only one run happens per session at a time.